**The base image of an Anthropic-hosted Claude Code cloud environment**

The base image is the provided image, with its pre-installed tools, that cloud sessions use in an Anthropic-hosted Claude Code environment. It can't be replaced entirely. Two ways of customizing it exist. A setup script, which runs before Claude Code launches, can install what is needed on top of the provided image. Alternatively, an image of your own can run as a container alongside Claude with `docker compose`.